Before the rest of an agency can use Claude in a new Claude for Government deployment, several pieces have to exist. An email domain must be verified, the identity provider must be connected, and there must be at least one organization with seats assigned to it. A routing rule also has to place people in that organization. A tenant administrator who has just received access to the deployment is guided through all of these by the tenant setup wizard.